**`drop_block` in the eval runner: pricing a compaction scheme**

`drop_block`, set in an eval runner's configuration and never in production code, measures what a client-side compaction scheme costs under preserved thinking on models such as Claude Fable 5.1. The harness runs unchanged, and `input_transformations` is recorded per response and joined to each conversation's score and token usage. The result may show that no compaction rewrite is required. The same run supplies the before number if the team later measures the append-only form offered by the Claude API beta `compact-2026-09-04`.